**Late results: messages they can share**

A late result, in async tools on the Claude Messages API, is a further `tool_result` for a call that was first answered with `status: "running"`. It doesn't need its own message. It can sit beside the final result for a call that Claude's code made through programmatic tool calling, or beside the answers to a `stop_reason: "tool_use"` response that has a pending server tool or MCP connector call. Here `toolu_01` is late and `toolu_09` answers Claude's code:

```json
{
  "role": "user",
  "content": [
    { "type": "tool_result", "tool_use_id": "toolu_09", "content": "42 rows" },
    { "type": "tool_result", "tool_use_id": "toolu_01", "content": "Build 7 succeeded" }
  ]
}
```